Five skills, 18 merchant tools and 4 presentation tools make up the Anthropic-hosted merchant agent that the anthropics/commerce-agents repository deploys on Managed Agents. They are declared, together with the model and effort, in the manifest `merchant-agent/agent.yaml` under `merchant-agent/managed-agents`. The agent's system prompt comes from `merchant_agent.prompt.build_static_system` with some differences; a reader can find those differences listed in the header of the derived file, `merchant-agent/system.md`.